**Can I switch thinking off on Claude Opus 5.6 from C#? I figured `ThinkingConfigDisabled` would work if I kept effort low.**

It can't be switched off. Thinking is always on for Claude Opus 5.6, Claude Sonnet 5.6 and Claude Opus 5.5. On those three models `ThinkingConfigDisabled` returns a 400 at every effort level, and a thinking budget gets a 400 as well.

In the Anthropic C# SDK you have two equivalent valid choices: leave `Thinking` out of `MessageCreateParams`, or send `ThinkingConfigAdaptive`, the mode where Claude decides when and how much to think. So remove the disabled config from your request. To influence how deeply these models think, set `OutputConfig.Effort` instead.